# Troubleshooting the install check for Claude Managed Agents sandboxes on Kubernetes

These entries cover the last step of installing Claude Managed Agents self-hosted sandboxes with the `cma-sandboxes` Helm chart: the install command and the `cma-dispatcher preflight` check that follows it.

**`helm install` does not return right away.** The `--wait` flag holds the command until the dispatcher is ready.

```sh
helm install cma oci://us-docker.pkg.dev/anthropic-public-registry/sandboxes/charts/cma-sandboxes --version <version> --namespace cma -f cma-values.yaml --wait
```

**The warm pool shows READY 0.** For `kubectl -n cma get sandboxwarmpool cma-sandbox`, that is normal on GKE, where the figure stays 0. On other platforms it should reach 2.

**`preflight` was started inside the dispatcher pod.** Move it to your own machine and use your kubeconfig. It reads templates, RuntimeClasses, StorageClasses, the namespace and the Deployment, and the dispatcher's Role grants none of those kinds. Set the three variables that the environment Secret holds, and pick a base URL that your machine can reach.

```sh
# GKE
ANTHROPIC_ENVIRONMENT_KEY="$KEY" ANTHROPIC_ENVIRONMENT_ID="$ENV_ID" ANTHROPIC_BASE_URL="$BASE_URL" \
  cma-dispatcher preflight -namespace cma -skip-network-probe -claim-mode direct -api-version auto
# eks, generic
ANTHROPIC_ENVIRONMENT_KEY="$KEY" ANTHROPIC_ENVIRONMENT_ID="$ENV_ID" ANTHROPIC_BASE_URL="$BASE_URL" \
  cma-dispatcher preflight -namespace cma -skip-network-probe
```

Keep `-skip-network-probe` in both forms until the network probe exists.

**`preflight` fails on GKE.** One GKE-specific cause is an Agent Sandbox add-on whose schema is too old to store `networkPolicyManagement`.

**It passed once, and the cluster has changed since.** An earlier pass says nothing about the present state, because no component repeats these checks while the dispatcher runs. Run `preflight` again after any change to the cluster, its network plugin, the Agent Sandbox controller or the chart's settings.